The Surveys table in the Zoom plugin's granular OAuth scopes reference (anthropics/knowledge-work-plugins) covers three Zoom Meeting API endpoints. "Get a meeting survey" is listed with `meeting:read:survey`, "Update a meeting survey" with `meeting:update:survey`, and "Delete a meeting survey" with `meeting:delete:survey`. According to the reference, each of the three scopes also exists with an `:admin` suffix and with a `:master` suffix, such as `meeting:update:survey:admin`.